**How to switch off `bypassPermissions` mode for an organization**

To take `bypassPermissions` mode away from developers who use Claude Code, an administrator adds one entry to the policy that the organization deploys, for example a `managed-settings.json` file. The entry is nested under `permissions`, next to any deny rules, and takes a string value:

```json
{
  "permissions": {
    "deny": ["Read(./.env)"],
    "disableBypassPermissionsMode": "disable"
  }
}
```

The line doing the work here is `disableBypassPermissionsMode`, set to `"disable"`.